**Q: I run platform engineering, and some of our agent jobs are compute-heavy. What would my team actually control if we used a self-hosted sandbox with Claude Managed Agents?**

Self-hosted sandboxes, announced in public beta at Code w/ Claude London 2026, move an agent's tool execution into an environment you configure. Anthropic says that your network policies, audit logging and security tooling apply there, and that files and repositories don't leave your perimeter. For compute-heavy work, you control compute sizing and the runtime image. What you don't take over is the agent loop: orchestration, context management and error recovery continue to run on Anthropic's infrastructure.